`.claude/skills/<skill-name>/SKILL.md` is the exact path at which Claude Managed Agents (beta) discovers skills in a GitHub repository mounted on a session. The `.claude` directory sits at the repository root, and each skill is one directory level deep under `skills`. A skill directory may carry supporting files beside its `SKILL.md`, as `release-process` does here:

```
your-repo/
  .claude/
    skills/
      code-review/
        SKILL.md
      release-process/
        SKILL.md
        scripts/
          run_checks.sh
  src/
```